# Losing MCP logins when you leave a gateway for Code Mode

Saved MCP server logins and plugin secrets are removed when you run `/logout` in Claude Code, so expect that loss if you disconnect from a gateway to use Code Mode. Code Mode is the experimental feature where Claude writes JavaScript that makes tool calls, and it isn't offered yet through a gateway or proxy. The logout is required, along with clearing the gateway's entries from user settings and removing its settings and key, for people who signed in to a Claude apps gateway.